A research project that scores well on just one of the two axes in its evaluation framework has done enough; a strong showing on both is not required. BLAST, for example, is rated very high on breadth of use but only low-to-medium on criticality, and is still assessed as having enormous cumulative impact. The bio-research plugin's Optimization Function Selection skill, in Anthropic's knowledge-work-plugins repository, names this principle "Either Axis Suffices."